**Is there a worked example of hand-rolling memory consolidation for Managed Agents, with my own schedule and transcript selection?**

The Claude Cookbook has a recipe for this, titled "Dreaming with a dynamic workflow": https://platform.claude.com/cookbook/managed-agents-cma-dreaming-with-a-dynamic-workflow

Some background on the term: in Claude Managed Agents, a dream is a job where Claude reviews past session transcripts and a memory store to produce curated memory. The built-in version is a research preview on the Claude API. The recipe is aimed at developers who want more control, and it shows how to build your own dream using prompts and models you choose. You also make three decisions yourself: when the dream runs, which transcripts it reads, and what it does with them.